`logLevel` is the client option that sets how much the Anthropic TypeScript SDK logs. The `ANTHROPIC_LOG` environment variable does the same job, and when both are present, `logLevel` overrides it.

```typescript
const client = new Anthropic({
  logLevel: "debug" // Show all log messages
});
```

All of the SDK's log messages exist for debugging only. Both their format and their content may change between releases.